**Building a missing r3_verify.md in `/math-proof:siege`**

DIR/r3_verify.md is the query that has a worker check the draft proof in the math-proof siege skill (DIR is the run directory). If it does not exist after the select step, the session creates it with the shell, without retyping anything, by concatenating a fixed instruction, a blank line, the line "## The draft proof", another blank line and the file DIR/proof.md. The instruction reads:

```
The document below is a draft proof. Check the argument step by
step: for every inequality, interchange, cited result, and 'it follows that', ask whether it actually follows
as written. List every error or gap in order of severity, and say explicitly whether the main claim is
proved.
```